**How do I actually use the SumUp plugin? What do I type?**

You ask Claude, in ordinary language, to help you build a SumUp integration. The SumUp plugin's listing in the Claude plugin marketplace suggests four prompts to try:

- "Integrate SumUp card payments into my Android POS app"
- "Add SumUp online checkout to my e-commerce site"
- "Set up SumUp Cloud API to control a Solo card reader remotely"
- "Add SumUp payment processing to my Node.js backend"

Each of these examples pairs a SumUp payment goal with the place where it belongs: an Android point-of-sale (POS) app, a web store, a Solo card reader or a Node.js server. They are offered as examples of the kind of request that the plugin handles.